**I drive Claude Code with stream-json input, and after upgrading, some MCP tools aren't there on the very first turn. Is something broken?**

Probably not, because Claude Code 2.1.274 changed startup on purpose. In sessions started with this flag, the first turn could previously wait up to 2 seconds for MCP servers that were still connecting:

```
--input-format stream-json
```

From 2.1.274, the first turn no longer waits for a still-connecting server when tool search defers that server's tools. Those tools arrive on a later turn. Both conditions matter here: the server must still be connecting, and its tools must be ones that tool search defers. The purpose of the change was improved startup in these sessions.